Diego's three testers can all log in to his time-tracking product with their Claude accounts, yet nobody else can. He is eager to request the sign-up prompt for everyone who adds his connector and wants to know what has to happen first.

His OAuth app is still in testing, where only test users can sign in. The next step in setting up signing in with Claude (beta, for remote connectors with a Verified listing) is to publish the app, which sends it to Anthropic for review so that any Claude user can sign in. Diego watches the app's status and continues when it is **Active**. He then submits the connector's sign-in option, which Anthropic also reviews. A developer whose app is already published skips the publishing, and the Claude Console may offer to submit both together.